**Q: My `.mcp.json` server has a `headersHelper`. Under `claude -p` the server connects, but the helper never seems to execute. What's going on?**

Claude Code doesn't run a `headersHelper` on a `.mcp.json` server while the folder is untrusted. It still connects the server, but with the static `headers` alone. In a `claude -p` or SDK session in a never-trusted folder, Claude Code prints a `headersHelper not run` line to stderr for each affected server, and that line includes the exact `~/.claude.json` key to set to trust the folder by hand.

In an interactive terminal session where you trusted only a parent folder, the trust dialog appears again. The helper runs once you accept, and until then the server also gets only its static `headers`.